# Questions and answers: HubSpot and Stripe in business-pulse

*What decides which tool feeds each part of the report?*
The business-pulse skill in Anthropic's Small Business plugin (GitHub repository anthropics/knowledge-work-plugins) keeps the mapping in `data_sources.md`, which pairs each pulse section with an MCP tool, a call offered by a connector. The calls are to be sent together as one parallel batch, not one after another.

*Which HubSpot tool builds the Pipeline section?*
`search_crm_objects` with type=deals does, because `get_crm_objects` needs explicit IDs. Deals are grouped by stage and their amounts summed.

*How are wins and new leads counted?*
Deals closed this week have a closedate in the window and the stage closed-won. New leads have a createdate in the window.

*Is a stalled deal the same as a cold deal?*
The two tests differ. A stalled or slipped deal is an open deal whose closedate is before today. A cold deal is in an open stage with `notes_last_updated` more than 7 days ago.

*Why does the cold test use `notes_last_updated`?*
That property is what HubSpot shows as "Last Activity Date" on deals. The skill warns that neither `hs_last_activity_date` nor `hs_lastactivitydate` exists.

*What does Stripe add when it is connected?*
It contributes three items to Revenue & Sales. Revenue is taken from invoices paid in the window through `list_invoices`. Failed charges come from an API read of charges or payment intents, and any above 200 in the business's currency are flagged. Any dispute opened in the window is placed, named, on the watch list.